**Q: My understanding is that I can give Claude a task from my phone and it keeps going even with my laptop shut. Have I got that right?**

You have. Anthropic's Claude product overview page says that you can start a task from your phone and Claude keeps working in the cloud even when your laptop is closed. While the task runs or once it finishes, you can check in, redirect Claude or review the result from anywhere. One condition applies, which is your plan: the feature comes automatically with the Pro, Max, Ultra and Team plans, and Enterprise plans can opt in.